**I signed up for the Claude Console a second time to start another organization, and it dumped me back into my old one. Bug?**

That is the intended behavior. One email address can create only one Claude Console organization, so signing up again with an address that already created one sends you back to that organization. To create a new organization, sign up with a work email address that isn't yet registered with Anthropic. The restriction covers creating only: your existing email can still be invited to other organizations, and you can switch between them on that same address.